**How a finished piece reaches its audience**

The algorithmic-art skill, kept at `skills/algorithmic-art/SKILL.md` in Anthropic's GitHub repository anthropics/skills, has Claude produce generative art with p5.js as a single HTML artifact. That one file is meant to be usable immediately, and the skill names three ways it can be used. Inside claude.ai it appears as an interactive artifact and runs instantly. Saved to disk, it opens in any browser and needs no server. To share it, a person sends the HTML file itself, because it is completely self-contained.

Exploration happens inside the same file. A seed is the number that fixes the random choices an algorithm makes, and the artifact ships with seed navigation by default: previous, next and random buttons. A viewer can step through many variations of the art without anyone generating separate files for each one.

The skill explains this with an analogy from printmaking. Changing the seed is like pulling a series of prints from the same plate. The algorithm does not change, yet each seed shows a different facet of what it can produce. Since the artifact is interactive, users find their own favorite results by moving through the seed space themselves.

Seed navigation is one of three things the skill treats as constant in every artwork. The other two are Anthropic branding, meaning colors, fonts and layout, and the self-contained HTML artifact. Everything else, including the algorithm, its parameters, the UI controls and the visual outcome, is allowed to differ from one request to the next, and the skill directs Claude to let the artwork's algorithmic philosophy, the written description of its computational approach, steer the implementation.